**I'm writing a client for the Claude API and want to fetch one federation rule and then change it. I was going to send a PATCH or PUT for the change. Is that correct?**

Use `POST` for the update. In the Claude API's beta organization endpoints, Get Federation Rule and Update Federation Rule share one path, which includes the rule's ID as `{federation_rule_id}`:

```
GET /v1/organizations/federation_rules/{federation_rule_id}
POST /v1/organizations/federation_rules/{federation_rule_id}
```

Sending `GET` to that path retrieves the rule, and sending `POST` to it updates the rule. Your client must authenticate both calls with an OAuth access token that has the `org:admin` scope, since Admin API keys are not accepted on these endpoints.